**Q: Our support team has Claude summarize hundreds of tickets a day and draft first-pass replies. It's simple work, but it's eating our Enterprise budget. Anything obvious we're missing?**

Test whether Claude Haiku can handle it. On Claude Enterprise, workflows that are high in volume and low in complexity are the ones where admins should evaluate Haiku, and ticket summaries and first-draft emails are both typical examples. Haiku has low token intensity and is meant for simple lookups, summaries and fast responses, so moving this kind of work to it can reduce consumption significantly.

Treat it as an evaluation, not an automatic switch: run some of your real tickets through Haiku and see whether it fits the job before you change the team's guidance.